World Wide Technology (WWT) saw its Claude usage grow from a couple hundred users in the first month to about 9,000 employees a month, according to Anthropic's case study on the company. That made Claude the most-used AI tool at WWT. The adoption came from the bottom up: WWT gave its employees Claude and encouraged them to experiment, and they went on to find hundreds of uses, from preparing quotes to researching customers.